An amateur marathon runner has a new lab report and several older ones. She wants to see which lines her lab marked as too high or too low, and then follow one of those measurements back through earlier tests.

The skill for this is `bloodwork-own-results`, part of the Bloodwork plugin in the Claude marketplace. It reads a person's own blood test results in Bloodwork and covers three things: their reports, one marker (a single measured item) over time, and what the lab flagged high or low. Its description says to use it when the person asks about their own blood tests.

Both of the runner's questions are about her own numbers, so both fall to `bloodwork-own-results`. The flags are the lab's own high and low marks. She gets the skill by adding the Bloodwork plugin through its "Add to Claude" link.